Ninety days is how far back Anthropic's worked example searches for conflicting notes while a HubSpot deal is being cleaned up. Nothing conflicting turns up in the invented scenario, so the item is closed without any action and is not among those offered for approval. The check is called notes hygiene, and it belongs to the cleanup path of crm-autopilot, a skill in the Small Business plugin.